Ample Computer, a website and app hosting plugin in the Claude marketplace, lets Claude manage the user's apps by listing, checking, renaming and deleting them. Its app tools are shown below, followed by two more tools the plugin includes:

```
ample_app_list
ample_app_get
ample_app_rename
ample_app_delete
ample_deploy
ample_execution_get
```